A saving of $0.152 USD separates two versions of the same 1-hour Claude Managed Agents session on Claude Opus 5.6, each with 50,000 input and 15,000 output tokens. One pays $0.20 for input and totals $0.58. The other pays $0.048 for input and totals $0.428, since $0.04 covers 10,000 uncached tokens and $0.008 covers 40,000 tokens read from cache. The feature at work is prompt caching, with this model's cache read multiplier of 0.05. That factor is not universal, because cache read prices differ by model.